A news publisher's developer is linking Claude to an internal photo archive. The connection gets turned away as forbidden, and he has already generated two fresh tokens with no change.

When the tunnel client for MCP tunnels in Claude Enterprise logs `HTTP 403 Forbidden`, a new token doesn't help. He needs to check each restriction that his organization uses:

- **IP allowlist:** If an egress address (the address that the stack's outbound traffic leaves from) is missing, he asks an Owner to add it.
- **Forward proxy, WebSockets:** The forward proxy has to allow WebSocket upgrades.
- **Forward proxy, Tenant Restrictions:** If there is a Tenant Restrictions list, it has to include the tunnel's organization.

An Owner here means an Owner or Primary Owner of the organization in claude.ai.